Twenty-two lookup tools and two agent tools add up to the 24 that come with one billing plugin in the Claude marketplace. Its lookups fall under six name prefixes, which are `invoice_lookup`, `subscription_lookup`, `customer_lookup`, `products_lookup`, `payment_intent_lookup` and `data_lookup`. The agent pair is `code_generation_agent_as_tool` and `docs_explanation_agent_as_tool`. This tool set belongs to the Chargebee plugin for Claude.